The deviation-reporting guidance in Anthropic's clinical-trial-protocol skill sends every protocol deviation (a departure from protocol procedures, eligibility criteria or good clinical practice) to the sponsor. Major deviations are reported immediately, within 24 hours, while minor ones are reported routinely along with data transmission. Major deviations also go to the Institutional Review Board (IRB) per IRB requirements, typically within 5-10 days. The site maintains a deviation log as documentation. These terms appear in the preliminary protocols that the skill drafts.